**The `host` field of the local GitHub connector**

`host` is an optional field in the local GitHub connector entry for Claude Desktop on third-party inference. It takes the base URL of a GitHub Enterprise Server instance, such as `https://github.example.com`, or of a GitHub Enterprise Cloud tenant, such as `https://<tenant>.ghe.com`. Leave it unset for github.com. The URL must use HTTPS, and an address that includes a port requires `clientId` as well.

```json
{
  "name": "GitHub",
  "server": "github",
  "clientId": "OAUTH_APP_CLIENT_ID",
  "host": "https://github.example.com"
}
```